**I figured the replays in `/claude-api preserved-thinking-migration` were a free local simulation. Will I be charged, and could my tools fire during a replay?**

You will be charged, but your tools will not run. This `claude-api` skill subcommand in Claude Code, which checks code for edits that invalidate preserved `thinking` blocks, sends its test requests and session replays to the Messages API for real. They cost the normal rates of whichever model is used. The skill tells you the cost first and waits for your approval before sending them. Every replay asks for just a few output tokens. It also sets `tool_choice` to `none`, which is why no tool executes during the replay.